30MB is the per-file cap to remember when moving files in or out of a Claude conversation where Claude runs code and builds documents. An uploaded CSV must fit under it, and so must a spreadsheet or presentation that you download. This number belongs to Claude's code execution and file creation feature, offered on all plans on web, desktop and mobile. It is not the limit for files sent to or saved from connected apps, which have limits of their own, and oversized PDFs can still be handled in Claude's computing environment.